Most Claude requests in a museum audio-guide backend show up in monitoring with their content recorded, but the ones tagged per visitor do not. The Python client was created with a tracer provider (the OpenTelemetry object that creates spans, the records of traced calls) and a content mode, and the tagging code passes a one-key dict.

The cause is how the Anthropic Python SDK treats overrides. `client.with_options()` returns a copy of the client and replaces the entire `open_telemetry` option rather than merging into it, so keys left out of the new dict are lost on the copy.

```python
client = Anthropic(
    open_telemetry={"tracer_provider": provider, "traces": {"content_mode": "content"}}
)

# Drops tracer_provider and traces on the copy
tagged = client.with_options(open_telemetry={"conversation_id": "conv_42"})

# Keeps them
tagged = client.with_options(
    open_telemetry={**client.open_telemetry, "conversation_id": "conv_42"}
)
```

Starting the override from `{**client.open_telemetry, ...}` preserves the tracer provider and content mode.